# The authorization code after a refused exchange

An authorization code in Claude Platform OAuth (a Beta Service, so details can change) is the value that your app receives on its redirect URI and trades for tokens at `https://auth.claude.com/v1/oauth/token`. It lasts 5 minutes and works once. A refused exchange sometimes spends it and sometimes doesn't, and the `error` value alone doesn't always tell which.

## Refusals that spend the code

Two cases use it up. One is a mismatch: the `redirect_uri` or the PKCE `code_verifier` doesn't match the code, and the endpoint answers `invalid_grant`. Correcting the value and resending the same code won't help. The other is `invalid_scope` returned because the `billing:attribution` scope was removed from your app.

## A refusal that leaves it alone

`unauthorized_client` means that your app isn't set up for the request. It uses up no code and revokes no refresh token.

## Other causes behind the same values

`invalid_grant` at the exchange also covers a code that expired or was used earlier, an approver who has since signed out, and a customer who approved again with the same scopes while their connection has a refresh token. Refresh requests can return `invalid_grant` as well, under their own failure handling.

`invalid_scope` has two further causes: the scope isn't allowed for the app, or a refresh of a billing connection included a `scope` parameter.

## A conflict that arises mid-flow

The token endpoint returns `user_profile_already_linked` when the user profile or the customer's organization was linked another way after the approval but before the exchange. On the redirect, the same value reports a conflict that existed at approval: the organization is linked to your app through a different profile, or the profile through a different organization.